**Acceptance tests for a Claude usage exporter**

These tests cover a job that copies rows from `GET /v1/organizations/analytics/usage` and `GET /v1/organizations/analytics/cost`, the two endpoints of Claude Platform's Usage and Cost Analytics API (beta).

**Test 1: it reads past the first page.** Query a range that has more than 20 rows. On these endpoints `limit` is a row count, with a default of 20 and a ceiling of 1,000. A job ported from the legacy Admin API reports may treat it as a bucket count, which is what it means on `usage_report/messages` and `cost_report`. If the job uses curl, it must resend identical parameters plus `page=<next_page>` until `has_more` is false. The SDKs and `ant` do the fetching themselves; PHP code goes through `pagingEachItem()` and Ruby code through `auto_paging_each`.

**Test 2: it survives an HTTP 410.** Simulate a 410 partway through. That status means the data refreshed and the cursor expired. The job passes if it begins again from the first page. Run this test for SDK builds as well, since an SDK iterator can hit the same 410.

**Test 3: it notices a filter typo.** Misspell a `models[]` value, then try an ID that doesn't exist. The API returns no error in either case; the filter simply matches nothing. The job should flag the empty result for review. Filters work on both endpoints, so test both.

**Test 4: it separates "not landed" from "zero".** Empty `data` with `data_refreshed_at: null` means that nothing has arrived for any part of the range. Data typically takes up to 4 hours and sometimes up to 24, so the job should retry later and record no total.